Get Plugin Version is an endpoint of the Claude platform's beta organization Plugins API that retrieves a single version of a Plugin. It can return a particular version selected by that version's ID, or it can return the Plugin's newest version. The path holds two placeholders, `{plugin_id}` for the Plugin and `{version}` for the version.

```
GET /v1/organizations/plugins/{plugin_id}/versions/{version}
```